**How do I find out which URL paths a read-only Claude Tag credential applies to? Java gives me `Optional.empty()`.**

Look it up in claude.ai, because the Claude Tag API doesn't reveal paths for read-only credentials. Their `path_prefixes` field is always `null`, whatever the credential actually matches, and `Optional.empty()` on `pathPrefixes` is how Java represents that. Python and Rust show `None`, and Ruby and Go show `nil`. The field is also `pathPrefixes` in PHP, and it is `PathPrefixes` in C# and Go.

Don't treat this value like an empty list. An empty `path_prefixes` list matches every path, whereas `null` on a read-only Bundle credential gives no information about its paths. The API is in beta and limited to Claude Enterprise organizations.